**Q: What happens if I fat-finger `remoteFileDownloads`? I assumed it would just fall back to the default.**

It won't. Claude Desktop treats a mistyped value, such as `limted`, as `none`, so users can't download any files from an SSH host or a WSL Code session. Capitalization is harmless, since letter case is ignored: `Limited` and `limited` mean the same thing.

On Windows the typo costs more when it sits in a machine policy (`HKLM`). Claude Desktop then refuses WSL sessions as well, even where machine policy sets `disableWslSessions` to `false`. If WSL sessions stopped right after you deployed the key, check that its value is spelled `limited`, `all`, or `none`. Claude Desktop reads the key from version 5.1231.0 onward.